Some older models have no entry of their own among the starting points for a Claude Opus 5.6 migration. An application on a Sonnet model older than Claude Sonnet 5 begins with the Claude Sonnet migration guide. For an Opus model older than Claude Opus 4.1, the changes and migration checklist to apply are the ones given for Claude Opus 4.1.